**Scheduling renewals without hard-coded durations**

One hour and one year are upper bounds in Claude Platform OAuth (beta), so a timer fixed to them may be wrong. An access token lasts at most an hour. A refresh token lasts at most a year measured from the moment the authorization code was exchanged; a connection refreshed eleven months in gets no additional year. For the real figures, an app reads `expires_in` for the `access_token` and `refresh_token_expires_in` for the `refresh_token` from any response that includes them.